**If one agent in a run writes a file, can another open it? What about the memory store I mounted, and do they see each other's chats?**

Files are shared, and conversations are separate. In Claude Managed Agents (beta), each agent in a workflow run (one execution of an agent-written program) works in its own session thread, and all of those threads work in the session's sandbox. Every thread therefore works with the same files, so a file written by one is there for the others. That includes the files of a memory store that the session mounts.

Conversation history is kept per thread: each thread has its own.